Rafael, a platform engineer, is documenting how his team's own Claude Code host machines behave. He has set the host to start in plan mode, and he wants to record whether Anthropic's service is told about choices like that.

It is, from Claude Code 2.1.337. That release changed self-hosted runners to tell Anthropic's service in three cases:

- the host asks for another model provider
- the host defaults to plan mode or accept edits mode
- the host bans auto mode in managed settings

Rafael's host defaults to plan mode, so his runner tells the service. The same would happen if he later switched the default to accept edits mode, asked for another model provider, or banned auto mode in managed settings.